**Q: Upgraded the Anthropic C# SDK to 13.22.0 and `last_error` is no longer directly under `delivery_health` on my beta telemetry destinations. Where did it go?**

It is under `delivery_health.traces`. Version 13.22.0 of the Anthropic C# SDK (2026-12-16) added support for telemetry destinations outside beta and removed the deprecated fields from the beta resource. The beta resource stopped sending a beta value by default and took the same fields as the generally available API.

Two things need updating in your code. Read `last_error`, `last_error_at` and `last_success_at` under `delivery_health.traces` instead of directly under `delivery_health`. Also, when you delete a telemetry destination, the API's response has `telemetry_destination_id` instead of `id`, so read the new field there.